**Where does Claude Code unpack a plugin's `.mcpb` bundle these days? I can't find `.mcpb-cache` anymore.**

As of Claude Code 2.1.325, plugin MCP bundles, meaning `.mcpb` and `.dxt` files, unpack under the plugins directory. Previously they went into `.mcpb-cache` inside the plugin's own folder. The move lets plugins in read-only folders load. Expect one side effect after updating: a bundle that was fetched by URL will download again, once.